A workflow run in Claude Managed Agents (beta) is the execution of an agent-written program that coordinates many agents, and the server carries it out in the background. You follow runs on the session's event stream. One session can have several runs open at the same time. While a run is under way, the agent that the session runs can keep working or end its turn, and it can check on the run.